Application-defined errors in the Model Context Protocol (MCP) specification 2026-07-28 are errors for purposes that the specification itself does not define. New codes for them SHOULD be allocated outside the JSON-RPC reserved range, which spans `-32768` to `-32000`. The remainder of the integer space is available for this use. As with every MCP error code, the value MUST be an integer.